An amateur novelist opens each Claude.ai chat by describing her chapter and what needs fixing. Halfway through, she often realizes she wanted blunt disagreement about the plot, and she had never said so.

Her omission is common. Anthropic's AI Fluency Index (February 2026) found that users told Claude how they would like it to interact with them in only 30% of the conversations studied, a sample of multi-turn Claude.ai conversations from one week in January 2026. The report calls the remedy setting the terms of the collaboration: being explicit about the kind of interaction wanted, in addition to the task itself. Establishing these expectations up front, it says, can change the dynamic of the rest of the conversation.

In practice, she adds a line to her first message, such as "Push back if my assumptions are wrong."